An admin setting up Claude in Slack can start without a complete list of the hosts a channel will call. Missing hosts surface during the work: Claude Tag says in the thread that a request was blocked and gives the hostname. The block comes from Agent Proxy, the layer that sandbox traffic passes through, when no setting allows that host. The remedy is a domain entry, a credential-free allowance for that hostname in a bundle that applies to the channel, followed by a retry.